**`mcpName` as verification information**

`mcpName` is a property added to the `package.json` of an npm package that contains a Model Context Protocol (MCP) server. The MCP Registry, currently in preview, verifies that a server's underlying package matches its metadata, and for npm packages that verification requires this property. Other package types, such as PyPI, NuGet, OCI and MCPB, are verified differently.

```diff
 {
   "name": "@my-username/mcp-weather-server",
   "version": "1.0.1",
+  "mcpName": "io.github.my-username/weather",
   "main": "index.js",
```